# Forum Thread: "Session Says `running` but Nothing Is Happening"

**Question.** I have a Claude Managed Agents session (beta) that uses async tools. It has shown `running` for a while, briefly flipped to `rescheduling`, and went back. I want to add a tool. Should I interrupt it, and is the session broken?

**Accepted answer.** Nothing you describe means that it is broken. `rescheduling` appears when a transient error occurs and the retry is automatic. A session that had really ended, through an unrecoverable error or archiving, would report `terminated`.

The long `running` period has a likely explanation as well. That status normally means that the agent is actively executing, but a session with async tools can hold it while the agent merely waits. This bears on your plan: interrupting in order to update the agent ends the work that the agent is waiting for.

If losing that work is acceptable, the order is:

1. Send a `user.interrupt` event with nothing else.
2. Wait for the status to reach `idle`.
3. Send the agent update.

One caveat applies to step 3. Workflow runs survive an interrupt, so if one is open the update will still be refused.

**Follow-up from the asker.** I waited instead, and it now says `idle`. Is the task finished?

**Reply.** It may be, since completed work lands in `idle` and never in `terminated`. The same status also appears when the agent wants a message from you, when it needs a tool confirmation, or while a workflow run remains open. Rule those out before you treat the task as done.